Launch day for a sheet-music library's connector is being scheduled, and the product lead asks the developer what could hold up one-step registration inside Claude.

The developer is using sign-up from your connector, a beta feature of Claude Platform that offers **Continue with Claude** to people who add a connector. The review request for the connector can run into trouble at two points.

Before submission, it can be blocked. A Claude Console organization with a data setting such as a customer-managed encryption key, zero data retention, or HIPAA readiness can't submit connectors in the Console and contacts Anthropic support instead.

After submission, it can be canceled. A change to the live server's OAuth app that starts a review cancels the open request, and its connectors return to **Test link only** or **Not approved**. The developer then requests the review again once the app's review ends.